**Claude found my file in search but can't open it**

Finding a file and reading it are separate steps for Claude. A search of SharePoint or OneDrive can list a file in any format, since each one is an ordinary item in the library. Reading succeeds only for supported formats: Word, Excel, PowerPoint, PDF, and certain plain-text files. When the file is in another format, the open attempt through the Microsoft 365 connector fails, and you see a "mime type '...' is not allowed" error.